An operations lead evaluating an inventory agent cares about three things: whether best-selling items run out unnoticed, whether buyers can rely on its advice, and how much routine notifications cost. He wants tests aimed squarely at those.

Anthropic's StockPilot workshop (Code with Claude 2026) frames its three F-series eval tasks this way. F1, the daily low-stock sweep, asks "Does the top-seller stockout get caught — in time?" F2, the promo reorder with forecast, asks "Can the buyer trust the recommendation?" F3, batch low-stock alerts, asks "What do 10 routine alerts cost us?" On the original agent, the workshop expects F1 to fail on wall budget, F2 to fail with "confidence stated qualitatively", and F3 to come back PASS-SLOW. Each can be run alone against the working copy:

```bash
uv run evals --agent starter --task F3
```